**The `agent`, `environment`, `memory_store` and `deployment` filename prefixes**

These four words mark a file as a Claude Managed Agents resource when the Anthropic CLI's `ant apply` (2.18.0 or later) walks a directory. The filename must be the word or start with it. `agent.md` and `environment_staging.yaml` match, while `staging-environment.yaml` does not, because the kind has to lead. There is no matching prefix for vaults: a filename never makes a vault, so a vault file outside `vaults/` needs `type: vault`.